# How to Turn a Raw Reorder Number into an Order

In the inventory-planner skill of Anthropic's small-business plugin, the formula for a reorder quantity yields a raw number that still needs adjusting. The term `sizing_velocity` below means the 28-day sales rate in units per day.

```
target    = (60 + lead_time_days) × sizing_velocity
order_qty = target − stock_on_hand − units_on_order
```

The skill gives Claude four rules to apply to that number.

1. **Account for inbound stock.** Units already on order always come off the target. If nobody knows how much is inbound, the recommendation must say that the number assumes nothing is on the way.

2. **Drop anything below zero.** A negative `order_qty` is never returned. It signals that existing stock is already sufficient, so the item belongs on the no-action list.

3. **Round to pack size, then test the result.** The default is to round up to a full pack. To test it, add the ordered units to stock on hand, divide by `sizing_velocity`, and compare the days of cover with a 90-day ceiling. If rounding up overshoots 90 days, round down and tell the owner that this was done. In the skill's filter example, 38 units on hand plus 240 ordered is 278 units, about 68 days at 4.1/day, so the round-up stands.

4. **Compare the whole vendor order with the minimum.** A minimum order quantity (MOQ) is almost always a dollar or unit floor per shipment, not per line, according to the skill's reference. Check the combined total first, since items that individually fall short may clear the minimum together. Splitting a single line to reach a shipment minimum brings in stock that nobody needs.